**One more request, or is the long answer done resuming?**

Each time a response from Claude Opus 5.6 comes back during a turn spread over several requests, the client has a yes-or-no decision to make. The answer is yes only if the response offers a usable token, as this fragment does:

```json
"stop_details": {
  "type": "max_tokens",
  "resumption": { "type": "available", "token": "Er0BCkYIBxgC..." }
}
```

Anything else means resuming is over. That includes a response with no such object, which is what `end_turn` and `tool_use` stops look like. In Resumable Messages, a Claude API beta enabled with `resumption-2026-10-08`, the field behind this decision is `stop_details.resumption`, and the type to look for is `available`.